**Run cost and cost per completed task**

Cost per completed task is the figure on which to compare Claude models in a model-selection eval, a set of cases that every model is run on. It is built from the run cost, which is the sum of what every call in one run costs. Divide the run cost by the number of tasks that the model completed, meaning the cases that it got right, and the result is that model's cost per completed task.